**Manual closed captions compared with live transcription in the Zoom Windows Meeting SDK**

The Windows captions guide in the Zoom plugin for Claude describes two related features served by one interface, `IClosedCaptionController`. Events for both arrive through `IClosedCaptionControllerEvent`.

| | Manual closed captions | Live transcription |
|---|---|---|
| How text is produced | Someone assigned by the host types it | Automatic speech-to-text, with optional translation |
| Multi-language translation | Supported when enabled | Supported when enabled |
| Message callback | `onClosedCaptionMsgReceived` | `onOriginalLanguageMsgReceived` for untranslated text, `onLiveTranscriptionMsgInfoReceived` for translated text |
| Message arguments | `const zchar_t* ccMsg`, `unsigned int sender_id`, `time_t time` | one `ILiveTranscriptionMessageInfo*` |

The manual side has two callbacks besides the message callback. `onAssignedToSendCC(bool bAssigned)` fires when the user is assigned to send closed captions, and `onManualCaptionStatusChanged(bool bEnabled)` fires when manual caption status changes.

On the transcription side, the original message and the translated message come through different callbacks with the same argument type, so a listener tells them apart by which method was called. A translation error triggers `onLiveTranscriptionMsgError`, whose two parameters, `spokenLanguage` and `transcriptLanguage`, are both `ILiveTranscriptionLanguage*`.

The controller's methods are not split across separate objects for the two features. The same `IClosedCaptionController` carries `SendClosedCaption(const zchar_t*)` and `StartLiveTranscription()`, along with `EnableCaptions(bool)`, `SetMeetingSpokenLanguage(int)`, `SetTranslationLanguage(int)` and `SetEvent(IClosedCaptionControllerEvent*)`.